**Missing properties and error codes on SDK errors**

When an error body lacks one of the properties that error bodies share, the Anthropic SDK for TypeScript sets the corresponding member to `null`. Where error codes are in use, two further members appear, `errorCode` and `details`, and both are narrowed by the class written for a particular code. All of these members are defined on `APIError`, as described in the CLAUDE.md of anthropic-sdk-typescript.